**Q: I was going to link our live Google Cloud project for EFS as a quick trial and unlink it afterward. Any reason not to?**

There are two. You can't unlink a project yourself once it's linked in Anthropic's Verification Portal, so check which Anthropic organization you're signed in to before you link anything. Also, a project that already serves production traffic can have its requests refused during setup, so don't use one.

This applies to platforms offering Enterprise Frontier Safeguards (EFS, in beta) to their customers on Claude models on Google Cloud (Google managed). Choose a project with no production traffic that is only for end customers with EFS. If another of your Anthropic organizations uses the project, ask your account team first.